Helen, an Owner of her consultancy's Claude Enterprise organization, has been asked to move all of Claude's processing to US servers before Monday. She pictures emailing instructions to eighty consultants so that each can adjust their own account.

No such email is needed. On a usage-based Enterprise plan, she finds the "US-only inference" setting and turns on its toggle. Inference is the model processing that occurs when Claude generates a response, and the setting keeps it within the United States for the entire organization at once.

The change should take effect instantly, though there may be some delay depending on which of the Claude apps a person is using. Helen can allow for that lag instead of assuming every app switched at the same moment.